**`claude_computer_use_allowed_apps_changed`**

`claude_computer_use_allowed_apps_changed` (`ClaudeComputerUseAllowedAppsChanged`) is the Compliance API update for an organization's allowed apps list for computer use. While that list is in use, its apps are the only ones on members' computers that Claude can ask to use. `current_value` is always set and holds the number of app IDs after the change, where 0 means the list allows no app. A null `previous_value` means that no list had been saved or that the stored list could not be read.